A nonprofit's developer has one Claude call that writes grant summaries and a second Claude call that reviews them against the funder's criteria. When the review finds problems, its comments land in a log that nobody reads, and the flawed summary goes out unchanged.

She has most of the evaluator-optimizer workflow pattern but lacks its feedback loop. In this pattern a Producer creates output and a Grader evaluates it against criteria. If the Grader rejects the output, feedback goes back to the Producer for improvement. The Producer submits a new version, the Grader evaluates again, and the cycle continues until the Grader accepts the output. To complete the pattern, she changes her code so that a rejection sends the reviewer's comments into another writing call, and a summary is released only after the Grader has accepted it.